**What replaces the MCP session ID as a key**

A server-generated nonce or the token subject takes over when an MCP server had tied authentication data, such as JWT claims or a PKCE verifier, to the session; 0.5% of surveyed repos did this auth binding. Explicit handles or the auth principal take over when application state was stored under the session ID, a pattern seen in 2.5%. These migrations and shares come from the 1000-repo survey in SEP-2567, the Model Context Protocol proposal created 2026-03-11 that removes sessions.